**Don't I need to opt in before Claude Code will fork subagents? And what if I'd rather Claude waited for a subagent instead?**

No opt-in is needed. Fork mode is on by default in Claude Code, and while it's on, Claude can start forks on its own. The environment variable `CLAUDE_CODE_FORK_SUBAGENT` controls the mode. Set it to `0` to turn fork mode off, and letting Claude wait for a subagent is one reason to do so:

```bash
export CLAUDE_CODE_FORK_SUBAGENT=0
claude
```

Set this way, the value lasts for the current terminal session. Adding the `export` line to your shell's profile file makes it apply to every session.